# Briefing: Building a Zoom RTMS Bot with the Zoom Plugin

**Subject.** An RTMS (Real-Time Media Streams) bot reads a Zoom meeting's media without appearing as a participant. This briefing summarizes the RTMS bot guide in the partner-built Zoom plugin in Anthropic's anthropics/knowledge-work-plugins repository.

**Fit.** The guide names four cases for the approach: observing or transcribing where no interaction is needed, invisible operation, processing external meetings (with permission), and keeping resource usage minimal. A bot that must be a visible participant with full meeting control calls for the alternative, a Meeting SDK Bot (Linux).

**Flow.** Work proceeds in six steps. The bot's session starts when RTMS is triggered, and the bot then waits for the `meeting.rtms_started` webhook. Third, it connects the signaling WebSocket with an HMAC handshake, and fourth, it connects the media WebSocket and subscribes to streams. The fifth step is processing media data, and the sixth is monitoring the connection mid-stream.

**Skills.** Three plugin skills are listed as required, and they map onto that flow. The zoom-rest-api skill covers triggering the RTMS start, though it is optional because RTMS can also be started manually. The webhooks skill receives the `meeting.rtms_started` event. The rtms skill handles the WebSocket connection and the media processing.

**Data handled.** In the processing step, the guide says the bot works with per-speaker Opus/PCM audio streams, video frames encoded in H.264, and real-time transcription text labeled by speaker.